**What exactly does `read:compliance_user_data` expose?**

*I'm reviewing a Claude Compliance Access Key request. The name suggests profile data only. Does it reach conversation content too?*

It reaches content as well as people. In the Compliance API, `read:compliance_user_data` reads:

- user chats and messages
- files and projects
- session metadata and session transcripts
- organization users, user preferences and group members

One more item opens up when the key also holds `read:compliance_org_data`. With both scopes together, it can read who made a Security posture attestation, returned as a user ID, on endpoints that include it. Security posture is the current results of most of an organization's security controls. The user-data scope alone does not reveal that attestation author; the pair of scopes is required.